An engineer builds a hosting setup that launches Claude Code sessions, each with its own config directory. He would like the folder holding each project's transcripts to have a short name that he picks.

Claude Code 2.1.234 added an optional environment variable for this case, `CLAUDE_CODE_PROJECT_DIR_NAME`. A host that gives each session its own config directory can set it to choose a short name for the per-project transcript directory.

A colleague on his team has a smaller request: one key that removes highlighted text selection inside the app. Version 2.1.234 covers that too with a keybinding action named `selection:clear`. Binding a key to it clears an in-app text selection, and the action also works in the agents view.